Early-stage founders who build on Claude and want help running their business with it are the audience for a membership program from Anthropic. Members receive access to offers, to tools, and to events, all meant to support the use of Claude in the business. Anthropic calls this program Claude Startups.